**Continuing a VS Code session of Claude Code from a browser or phone**

A session started in VS Code does not have to stay at that desk. Claude Code's VS Code extension gained a bridge to claude.ai/code on March 18, 2026, which let people pick the session up from a phone or a web browser. The slash command that creates this bridge is `/remote-control`, and release 2.1.79 brought it to the extension.